**The Claude Managed Agents migration checklist**

The migration checklist for Claude Managed Agents (beta) has six steps:

1. Create an environment with the networking and runtimes the agent needs.
2. Port the system prompt and tool selection to an agent definition.
3. Replace your loop with a session and its event stream.
4. Upload local files through the Files API and mount them as `resources`.
5. Run custom tool handlers in your event loop, responding to `agent.custom_tool_use` events.
6. Run a test session before pointing production traffic at the migrated flow.

On Amazon Bedrock, parts of the migration guidance don't apply as written.